A state agency employee hears that a food bank's software vendor uses AI to code her state's rules, and she asks who checks that the result matches the guidance her office issued. For FreshTrak, Mid-Ohio Food Collective's platform, people do. Each state that adopts FreshTrak brings its own eligibility logic, reporting formats and consent language. Anthropic's case study explains that when Claude implements those rules, the Food Collective's engineers and local program staff still own the content expertise and the relationships with state agencies. Their part has three steps. They interpret each requirement, they review every rule Claude implements against the state's guidance, and they sign off before anything ships. Chief Innovation Officer Nick Davis said Claude "was willing to be reviewed, challenged and sent back."